# Annotated reference: the three shapes of the `jwks` field

In Workload Identity Federation for the Claude API, Anthropic verifies the signature on each JWT that a workload exchanges for an access token. The public keys come from a JWKS (a document of JWK key objects), and the `jwks` field on the issuer registration says how Anthropic gets them. Its `type` is one of three values, and each value has companion fields that cannot be mixed with another type's.

```json
{ "type": "discovery", "discovery_base": "https://..." }
```

This is the default. Anthropic requests `<discovery_base or issuer_url>/.well-known/openid-configuration`, takes `jwks_uri` from that document, and downloads the keys from that address. `discovery_base` is optional and is set when the discovery URL differs from `issuer_url`. The mode needs a standard OIDC discovery document on the public internet, which most managed providers serve, including EKS, GKE, Cloud Run, GitHub Actions and Entra ID.

```json
{ "type": "explicit_url", "url": "https://..." }
```

Here Anthropic reads the JWKS straight from `url`. It never connects to `issuer_url`, which serves only as the string compared with the JWT's `iss` claim. Pick it when no discovery document exists, or when discovery is internal-only while the JWKS is public.

```json
{ "type": "inline", "keys": [...] }
```

With `inline`, the registration holds the keys and Anthropic makes no outbound request. The value of `keys` is the array inside the JWKS document, without the wrapper object. Again `issuer_url` is used only for the `iss` comparison. Air-gapped environments, self-managed Kubernetes clusters with cluster-internal issuer URLs, and teams wanting explicit control over rotation use it. Nothing refreshes these keys: after the identity provider rotates, all exchanges fail signature verification until you update the issuer with the new JWKS.

The two fetching modes, `discovery` and `explicit_url`, also take an optional `ca_cert_pem` string for an issuer whose TLS certificate comes from a private CA.